While reviewing the setup of a real-estate listing analyzer, a developer assumes the agent can't launch large multi-agent jobs, because nobody ever opted in. The agent was recently switched to the `multiagent_20261001` type in Claude Managed Agents (beta), with nothing said about such jobs.

The assumption is wrong. On the `multiagent_20261001` type, the `workflows` setting is enabled by default. It controls dynamic workflows, which let the agent start a workflow run for work with many pieces, such as hundreds of documents. The setting is on in these cases:

- The agent is created with this type, without `workflows` or with `workflows: null`.
- The agent is switched to this type, without `workflows` or with `workflows: null`.
- An update sends `workflows: null`.

The listing analyzer falls under the second case, so it already has the ability. Turning it off takes an explicit `workflows: {"type": "disabled"}`.